Devon leads a platform team. A few engineers report that the Claude Code CLI on Microsoft Foundry fails with `DeploymentNotFound`, and Devon finds that the model name in their shell profiles matches nothing deployed in the team's resource. One engineer has been guessing at names.

A mismatch like this has two fixes, and either one is enough.

The first changes Claude Code's side: set or pin the model to the name of a deployment that already exists. Pinning means setting the matching variable to the deployment name. For deployments named after their model IDs:

```bash
export ANTHROPIC_DEFAULT_SONNET_MODEL='claude-sonnet-5'
export ANTHROPIC_DEFAULT_HAIKU_MODEL='claude-haiku-4-5'
```

The second changes Azure's side: create the missing deployment in the Microsoft Foundry portal, which requires RBAC permissions to create deployments. Devon selects a specific model version there rather than "auto-update to latest."